Choosing the right tool, searching the web, pulling in a document, calling an external tool and shaping the result are the jobs handled by one agent built on Claude in Microsoft Foundry hosted on Azure. Tool search handles the choice of tool, the MCP connector carries the external call, and structured outputs shape what the agent returns. The build of this agent appears in the webinar "Claude in Microsoft Foundry: Tool Integrations in Practice."